After a job transfer from Lucknow to Coimbatore, a bank clerk has new power, water and internet providers. He wonders whether a bill-checking tool inside Claude reaches companies in a different part of the country.

The Claude marketplace listing for MyBills AI, a plugin that checks Indian household bills in the chat, gives a figure for its reach. It says that search works across 300+ billers all over India. A biller is the company that issues the bill, such as an electricity or broadband provider. That count of more than 300 is the listing's own claim. To see whether his new providers are among them, the clerk can type a company name or a bill type such as Electricity or Water, then look for his company in the numbered list that MyBills AI offers.